**Adding an interactive connector in claude.ai or the desktop app**

An interactive connector, which displays a connected service's app inside a Claude conversation, is added from the Connectors directory in claude.ai or the Claude desktop app, following the steps for adding a connector from the directory. Its app comes with the connector. Once the connector is connected, there is nothing else to turn on for the app.